Claude API requests can vanish from traces and performance monitoring when an application moves to `anthropic` Python SDK 1.x. The gap arrives silently. It affects monitoring that hooks into `httpx`, the HTTP library of SDK 0.x, because 1.x replaced that library with its fork `httpx2`. A team upgrading from 0.x should check its observability setup for hooks of this type. With Sentry the name to look for is `HttpxIntegration`. With OpenTelemetry it is `HTTPXClientInstrumentor` or its module path:

```
opentelemetry.instrumentation.httpx
```